Nothing leaves a ski resort's office network except through an outbound relay at `proxy.example.corp:3128`, and the resort wants staff to reach its lift-maintenance MCP server from claude.ai. An MCP tunnel in Claude Enterprise connects that server, using a stack of containers that the engineer runs with Docker Compose.

The relay is a forward proxy, and the stack reads its address from the `HTTPS_PROXY` environment variable. Two services need it: the tunnel client (`tunnel-client`) and the setup component (`setup`). The engineer's first draft began the value with `https://` to match the variable's name, but the address has to start with `http://`:

```yaml
    environment:
      HTTPS_PROXY: http://proxy.example.corp:3128
```

She adds that line under `environment` for each of the two services in `docker-compose.yaml`. The similarly named `HTTP_PROXY` variable must not be set. A network without a forward proxy needs none of this.